**Walkthrough: preparing for a visit with Elation Health's Clinical Insights**

Consider a primary care clinician about to see a patient with multiple conditions managed over years. Preparing by hand means going through a dense, longitudinal chart and stitching notes, labs, vitals, medications and problem lists into one health story, which cuts into time for patient care. Clinical Insights, a feature of Elation Health's electronic health record (EHR) that runs on Claude Haiku 4.5, offers another route.

1. **Click a button before the visit.** The buttons are customizable. Two examples are "Summarize last three visits" and "search for a condition."
2. **Read as the answer arrives.** The UI streams responses, so reading can begin while the text is being generated.
3. **Review the summary.** Claude Haiku 4.5 condenses the most relevant information: recent assessments, treatment changes, lab trends, vitals and follow-ups.
4. **Check the citations.** The summary points back to the underlying notes, labs and problem list entries.
5. **Write a custom prompt for a wider view.** Many clinicians use custom prompts to gather clinical events, messages, new results, incomplete care plan items, open care gaps and outside records into a single, explainable view.

In Anthropic's customer story on Elation Health, clinicians report that the feature helps "cut through the overload of EHR data." They describe quick summaries of focused condition management, recent visits and abnormal results, and even of conditions that are suspected but not documented. The story also reports that the median wait before insights start to appear fell by 61% when Elation migrated the feature to Claude.